To summarize or compact a Claude API conversation while reading from its existing prompt cache, build the extra request from the original's exact prefix. Keep `model`, `tools` and `system` unchanged and place the new instruction last. Any variation in those fields, however small, forfeits the whole cache. Sub-agent calls follow the same rule, since all of these side requests are fork operations on a parent.